Whether a material contracts schedule draws on practice-level context or on a specific matter depends on the `## Matter workspaces` setting in the practice-level CLAUDE.md. In-house users have `Enabled` set to `✗` by default, so practice-level context applies. With the setting enabled and no active matter, Claude is to ask: "Which matter is this for? Run `/corporate-legal:matter-workspace switch <slug>` or say `practice-level`." This check is written into material-contract-schedule, a skill in Anthropic's claude-for-legal corporate-legal plugin.